**Q: In the litigation-legal profile, what do "landscape", "house style" and "severity vocabulary map" mean?**

They are three groups of the practice profile in the litigation-legal plugin from Anthropic's claude-for-legal repository, each listed by the `/litigation-legal:customize` skill.

Landscape records your regular adversaries, friendly and unfriendly venues, judges to know, and standing relationships with outside counsel (abbreviated OC in the plugin). House style covers brief style, declaration format, the demand letter template, deposition outline structure and the legal hold template. The severity vocabulary map holds how you translate severity labels across three kinds of output: client, internal and court-facing.